**Q: I'm new to this. Often all I have is a partial reference or a case number scribbled in my notes. Can Legal Data Hunter do anything with that, or do I need to know exactly what I'm searching for?**

It is built to handle that situation. Legal Data Hunter, a plugin in the Claude marketplace, lists resolving loose citations as one of its functions, and it names three forms of citation: ECLI identifiers, CELEX identifiers and case numbers. If you have a topic instead of a reference, it offers search with "hybrid semantic + keyword filters", which combines matching by meaning with matching by the words themselves. The third listed function is fetching the full text of a document, so Claude can retrieve the whole document.